`content.body` and `attachments[].url` carry the caption and the media of a HubSpot social post in the canva-creator skill of Anthropic's small-business plugin. According to the skill's HubSpot staging reference, `content.body` is a string of caption text with a maximum of 2,000 characters, and `attachments[].url` must be a public URL. A Canva export URL, such as one for an exported PNG, works:

```
"content": {
  "body": "<approved caption text>"
},
"attachments": [
  {
    "url": "<canva_export_png_url>"
  }
]
```